**Three ways a Zoom App reaches data: a comparison**

A Zoom App is a web application that runs inside the Zoom client's embedded browser, with a frontend loaded in Zoom and a backend on the developer's own server. The Zoom Apps architecture guide, part of the zoom-apps-sdk skill in the Zoom plugin of the anthropics/knowledge-work-plugins repository, sorts an app's data access into three layers. They differ in the mechanism used, the data returned and the authentication demanded.

| Layer | Mechanism | Data | Auth required |
|---|---|---|---|
| Contextual | SDK APIs such as `getMeetingContext` | Meeting, user and participant info | `config()` only |
| Server-side | REST API, called via the backend | Full Zoom API (users, meetings, recordings) | OAuth tokens |
| Header | `X-Zoom-App-Context` header | User identity, meeting context | Client secret |

The contextual layer runs through the Zoom Apps SDK (`@zoom/appssdk`), the bridge between the frontend and the Zoom client. Once the frontend has called `config()`, it needs no further authentication to ask about the meeting, the user or the participants.

The server-side layer reaches the full Zoom API, covering users, meetings and recordings. Its calls go from the app's backend to the Zoom REST API, and they depend on OAuth tokens.

The header layer relies on an encrypted HTTP header that Zoom sends when it loads the frontend. `X-Zoom-App-Context` carries the user's identity and the meeting context, and reading it takes the app's client secret. A backend can therefore identify the user through this layer without OAuth.